The `workspace_ids[]` filter restricts Claude Platform's legacy usage report to chosen workspaces, taking one workspace ID per occurrence:

```text
workspace_ids[]=wrkspc_01JwQvzr7rXLA5AGx3HKfFUJ&workspace_ids[]=wrkspc_01XYZ789ABC123DEF456MNO
```

There are two places to find the IDs: the List Workspaces endpoint and the Claude Console. The filter goes on `/v1/organizations/usage_report/messages` in the Usage and Cost API for Claude Console organizations. Keys scoped to a single workspace, including workspace keys, don't work for authenticating this call.